**I'm new to the Claude Cookbooks repo and saw there's a command for PR reviews. Could you walk me through what happens from start to finish?**

The `review-pr` slash command in anthropics/claude-cookbooks is organized as six steps. Step one is checking out the pull request. In step two, Claude gathers context about the PR. Step three is the review of the code changes, and step four presents that review to you. The fifth step asks whether you want the review posted, and the sixth posts it to GitHub, but only if you approve. So the first four steps produce a review for you to read, and the last two decide whether it is published.